Virtual Puppet Theater, Rene Hangstrup Møller's entry in Anthropic's Built with Opus 4.7 Claude Code hackathon, is based on Bun, Vite and TypeScript. It uses MediaPipe hand tracking, running in WASM, and Three.js to render the puppet stage in 3D at 60 fps. A small WebSocket server connects to Claude Opus 4.7 via the Anthropic SDK to drive the AI puppet's dialogue and generate 3D props on the fly. Voice input comes through the Web Speech API, and voice output through ElevenLabs, with browser speech synthesis as a fallback.